`/claude-api` starts a command that has Claude preview a migration to Claude Sonnet 5.6:

```text
/claude-api list what breaks moving to claude-sonnet-5-6. Don’t edit code.
```

The first part asks for a list of what would break, and the closing instruction tells Claude to leave the code alone. Developers who use a cloud platform have one more preliminary step, which is checking that platform's model ID and setup before they update any code.